**Sending logs, metrics, and traces to different destinations from Claude Desktop 3P**

Splitting telemetry by signal, for example logs to one system and metrics to another, has to happen in the OpenTelemetry collector when Claude Desktop on third-party (3P) has `otlpEndpoint` set. That single address receives every signal. Claude Code's own settings on the device, including managed settings, can't override it for sessions in the Claude and Code tabs. Those sessions disregard `OTEL_EXPORTER_OTLP_LOGS_ENDPOINT`, `OTEL_EXPORTER_OTLP_METRICS_ENDPOINT`, and `OTEL_EXPORTER_OTLP_TRACES_ENDPOINT`.